**Q: Found an internal README warning that Anthropic's Go SDK is "alpha, use with caution." How stale is that?**

It is two stages behind. Anthropic's Go SDK, hosted at https://github.com/anthropics/anthropic-sdk-go, moved from alpha to beta on March 31, 2025. It then moved from beta to its first stable release on May 22, 2025, the same day that Claude Opus 4 and Claude Sonnet 4 launched.

The alpha label therefore stopped being accurate on March 31, 2025, and a beta label would have been accurate for less than two months afterward. Update the README to say that the Go SDK had its first stable release on May 22, 2025.